**Which server tool results can supply URLs to `web_fetch`**

The Anthropic Terraform provider, which is in public beta, manages Claude Managed Agents resources as code, and its `anthropic_beta_agent` resource defines one Managed Agents agent. Within that resource, the block `tools.agent_toolset_20260401.configs.web_fetch.url_sources.server_tool_results` decides which results from the `web_search` and `web_fetch` tools contribute URLs that may be fetched.

The block takes one of four options. `all` is the default, and it lets the results of both tools contribute. `none` lets no tool's results contribute. `only` and `except` each carry a `tools` list, and every name in that list must be "web_search" or "web_fetch".

The two lists work in opposite directions. `only.tools` names the tools whose results contribute fetchable URLs, while `except.tools` names the tools whose results do not. Each list needs between 1 and 128 entries, and no name may repeat. An empty list is rejected in both cases: an author who wants to leave out no tool's results writes `all` in place of an empty `except` list, and an author who wants to allow no tool's results writes `none` in place of an empty `only` list.

Every list entry has one required attribute, the string `name`. Names are compared exactly, so upper and lower case letters count as different. This fragment, placed inside `url_sources`, lets only search results contribute URLs:

```terraform
server_tool_results = {
  only = {
    tools = [{ name = "web_search" }]
  }
}
```